**I use Claude Code in VS Code and often drop in screenshots while Claude is still working. On my older install that seems to cause repeated image errors. Is the timing relevant?**

It was before Claude Code v2.1.299. Claude Code normally resizes large images automatically, but in VS Code, the Desktop app, and the Agent SDK, images attached while Claude was working missed the resizing that other attached images get. They reached the API at their original size, and in long conversations that led to repeated image errors.

Update Claude Code to v2.1.299 or later. The API accepts images up to 8000 pixels on the longest edge for a single image, or 3000 pixels with more than 20 images in context.